Capitalization is the detail to watch when porting a bearer-token connection to Amazon Bedrock's `bedrock-mantle` endpoint between languages with the standard Anthropic SDK client. PHP's `Anthropic\Client` spells the address option `baseUrl`, while TypeScript spells it `baseURL`; both take the token as `apiKey`. Python and Ruby use `base_url` and `api_key`. In all four, the address is `https://bedrock-mantle.{region}.api.aws/anthropic`, leaving off `/v1/messages`, so `us-east-1` gives `https://bedrock-mantle.us-east-1.api.aws/anthropic`. SigV4 signing isn't possible on this path, which handles bearer tokens alone.